**Forum thread: "My agent goes idle and I can't tell whether it's my turn" (Managed Agents, PHP)**

**Question.** I use the PHP SDK with Claude Managed Agents (beta). My agent has a custom tool that runs our test suite. I get `session.status_idle` while the work is clearly unfinished. What do I owe the session?

**Accepted answer.** Look at `$event->stopReason->type`. If it is `requires_action`, the session is waiting on your code. Stay on the stream, and deal with each paused call at the event for that call.

For your test runner, the relevant event is `agent.custom_tool_use`. Start with its `evaluated_permission`. A value of `ask` means the call must be confirmed before the tests start. A value of `deny` means you do not run them and you do not reply. When the tool has properly run, post the outcome:

```php
// $event is the agent.custom_tool_use event
$client->beta->sessions->events->send(
    $session->id,
    events: [
        [
            'type' => 'user.custom_tool_result',
            'customToolUseID' => $event->id,
            'content' => [['type' => 'text', 'text' => 'All 42 tests passed.']],
        ],
    ],
);
```

`customToolUseID` is camelCase in PHP and holds `$event->id`, which ties the result to the call. The message sits inside a text content block.

**Follow-up from the asker.** My process sometimes restarts. Could I miss a paused call?

**Reply.** Yes, because a new stream carries only events that occur after it opens. Once you have reopened the stream, go through `$client->beta->sessions->events->list($session->id)` and find any tool call with permission `ask` that lacks both a confirmation and a result. It is still paused. Answer allow or deny as you would for a live one, and choose deny if no person is watching the run.